A game modding platform's developer tried flipping the sort direction to get past a "busy" reply while reading a days-long session recorded on a colleague's machine. That is no fix, because the error might occur with either `order` value.

The reply is a 429 with the error code `transcript_read_server_busy`. In Anthropic's Compliance API, only the local session messages endpoint returns it, for a page of a very large session:

```text
GET /v1/compliance/apps/sessions/local/{session_id}/messages
```

Recovery needs patience rather than a changed request. The client waits the number of seconds in the `retry-after` header and sends the same request again, unchanged. It keeps the same `page` value, or sends none if the original had none. If the error returns, the client waits and retries in the same way.